**Q: Do I have to reconnect a folder every time I move it? I reorganize my Mac a lot.**

Often you don't. A Claude session running in the cloud loses track of a connected folder once it's renamed or moved, but Claude Desktop on macOS 14 or later can locate the folder in its new place. It then shows a prompt asking whether to keep the folder connected to the session, which saves you from connecting it again.

For cloud sessions hosted by Anthropic, this needs Claude Desktop 6.6395.0 or later. The prompt also has exceptions, such as a move to another drive or to the Trash. In those cases you connect the folder again from its new location.